**Sending the hard cases "upstairs" to a bigger model**

An email attachment scanner, run by an organization Anthropic has verified, uses a two-step design. Ordinary files go to Claude Fable 5, and anything suspicious is escalated to Claude Mythos 5, on the assumption that the second name means a larger, pricier tier.

The assumption is wrong. Claude Mythos 5 is the same model as Claude Fable 5, and the two share specifications and pricing: a 1M-token context window, 128K max output, and $10 / $50 per million input / output tokens. Starting on Claude Fable 5 therefore saves nothing per token, and escalating gains no extra capacity.

What separates them is who they are offered to and why. Claude Mythos 5 is the version for defensive cybersecurity work, available to organizations verified through Anthropic's verification programs, such as the Cyber Verification Program.